No dedicated parameter exists for temporary tokens on the beta Python client for Claude Platform on AWS: a token derived from AWS credentials is supplied just like an API key from the AWS Console. Produce it with AWS's token-generator library, give it to `AnthropicAWS` as `api_key`, and rebuild the client with a new token when the old one lapses. The class that produces this short-term API key is `TokenGenerator`.

```python
from anthropic import AnthropicAWS
from token_generator_for_aws_external_anthropic import TokenGenerator

generator = TokenGenerator(region="us-west-2")
client = AnthropicAWS(api_key=generator.get_token(), aws_region="us-west-2")
```